The fto-triage skill in the ip-legal plugin of Anthropic's claude-for-legal repository tells Claude to begin by reading the practice profile, the file that the plugin's cold-start interview writes:

```
~/.claude/plugins/config/claude-for-legal/ip-legal/CLAUDE.md
```

If that file contains `[PLACEHOLDER]`, the first instruction is to stop and direct the user to `/ip-legal:cold-start-interview`, the command that configures the profile.